"The 4 Properties of AI" is a tutorial on Claude Academy, listed under "Capabilities and limitations" in the "How AI works" collection. It gives a full overview of the 4 properties of AI. The tutorial also works as a quick reference for understanding the things that make AI capable in some situations and limited in others.